Diego is a student working on a web project for a course. When he wants help with one file, he describes it in words ("the one that handles the login form") or pastes its contents into the prompt. The project has two files that fit his description, and the pasting is tedious.

Claude Code lets him point at the file directly. Typing `@` followed by a path references it in the prompt, and the same syntax works for a directory:

```
Explain the validation logic in @src/login/form.js
Compare it with the helpers in @src/utils
```

The first line references a single file and the second references a directory. Diego writes the rest of the request in ordinary language around the path. Claude Code's shortcuts vary slightly by terminal and IDE, and pressing `?` in a session lists those for his.